A count of zero canceled requests in the reply to a cancel call does not mean the call failed. In an example response from Claude's Message Batches API cancel endpoint, two requests are still counted as `processing`, and `succeeded`, `errored`, `canceled` and `expired` are all 0. The batch has no end time or results URL yet. The fields showing that cancellation began are `processing_status` and `cancel_initiated_at`, seen in this excerpt of the `message_batch` object:

```json
{
  "type": "message_batch",
  "processing_status": "canceling",
  "request_counts": {"processing": 2, "succeeded": 0, "errored": 0, "canceled": 0, "expired": 0},
  "ended_at": null,
  "cancel_initiated_at": "2024-09-24T18:39:03.114875Z",
  "results_url": null
}
```